**Overriding a saved display preference**

Noor teaches programming workshops. She once ran `/tui fullscreen` in Claude Code, which saved her `tui` setting, and she likes the result for daily work. For a demo she wants the conversation to flow through the terminal's normal scrollback, whatever that saved choice says.

Her saved mode is fullscreen rendering, a research preview of the Claude Code CLI, and what she wants for the demo is the classic renderer. The environment variable `CLAUDE_CODE_DISABLE_ALTERNATE_SCREEN=1` forces the classic renderer regardless of the saved `tui` setting:

```bash
CLAUDE_CODE_DISABLE_ALTERNATE_SCREEN=1 claude
```

One exception matters if her demo includes background work. Background sessions opened from agent view or `claude attach` always use fullscreen rendering, and the variable doesn't apply to them.